Three numbered options decide what happens at the start of a session: 1 selects Research Only, 2 selects Full Protocol, and 3 exits. They are offered through a welcome message, and Claude is instructed to wait until the user has chosen before executing the selected mode. This opening sequence is what the clinical-trial-protocol-skill, in the anthropics/life-sciences GitHub repository, asks for upon invocation.